A finished session leaves its transcript behind in Claude Managed Agents (beta). Sessions are stateful resources, and the transcript persists up to the point when you delete it. The retention classification of the feature is "not eligible" for zero data retention, abbreviated ZDR. Self-hosted Managed Agents under Legacy ZDR is the only case that is excepted from that classification.